Code execution completion is marked by a `code_execution_tool_result` block in programmatic tool calling, the Claude API feature where Claude's code calls tools through `code_execution_20260120` or later. It arrives when all tool calls are satisfied and the code has finished. Its `content` has the `type` `code_execution_result`, along with `stdout`, `stderr`, `return_code` and a `content` array.

```json
{
  "type": "code_execution_tool_result",
  "tool_use_id": "srvtoolu_xyz789",
  "content": {
    "type": "code_execution_result",
    "stdout": "Analysis complete. Top 5 customers identified from 847 total records.",
    "stderr": "",
    "return_code": 0,
    "content": []
  }
}
```